**Task retention and expiry under SEP-2663**

SEP-2663, the MCP Tasks Extension proposal created 2026-04-27, does not require servers to keep tasks (asynchronous handles for tool call results) indefinitely. After purging an expired task, a server remains compliant if it returns an error stating that the task cannot be found. The SEP's examples use `-32602` for both "Failed to retrieve task: Task not found" and the expiry case shown below. The proposal is a Final, historical record, and the current specification is authoritative.

```json
{
  "jsonrpc": "2.0",
  "id": 71,
  "error": {
    "code": -32602,
    "message": "Failed to retrieve task: Task has expired"
  }
}
```